One sandbox, one set of files and the same vault credentials: agents that can safely share all three, and that can run in the organization that runs the session, have an extra migration choice in Claude Managed Agents (beta). Where code in a `limited` sandbox calls the Claude API to pass work between such agents, you can use multiagent orchestration instead. Agents that miss either requirement need another route, for example a custom tool or calls issued from your own machine, CI or servers.